**My manager wants a short write-up on Claude Opus 4.8 before we keep it in our support bot for another quarter, and one heading is "How was it safety-tested?" What do I cite?**

Cite the Claude Opus 4.8 system card, at https://www.anthropic.com/claude-opus-4-8-system-card. That document covers the safety evaluations for Claude Opus 4.8, along with the deployment decisions for the model, so it is the right reference for that heading.

Your write-up should probably also note where the model stands. Claude Opus 4.8 (`claude-opus-4-8` on the Claude API) was released on May 28, 2026 and has the status Active (legacy). It is still available, with retirement not sooner than May 28, 2027, and Anthropic suggests considering a migration to Claude Opus 5.6, the current Opus model.